Starting a brand-new Model Context Protocol (MCP) server, Amara copies ideas from a colleague's notes. The notes list three kinds of request a server can direct at the client: elicitation, sampling and roots. She plans to support all three for completeness.

She should cut two of them. In MCP, a server asks for client input by returning an `InputRequiredResult` within its reply, and sampling and roots requests are delivered through that same mechanism. However, sampling and roots are both deprecated as of protocol version `2026-07-28`, and new implementations should not use them. The fact that `InputRequiredResult` carries them is not a reason to build on them. For her fresh project on `2026-07-28`, Amara leaves sampling and roots out and keeps elicitation, in which the client has the host ask the user for input.